Under CMEK (customer-managed encryption keys), the two parts of a Security posture attestation in claude.ai are handled differently. The attestation records how an organization stands on a security control. Its comment, the saved written answer, is stored encrypted with the organization's key. Its fields, such as the control and the value, are stored but not encrypted with that key. Any comment saved before the key takes effect stays under Anthropic's key.